**Q: What's the minimum I have to configure for the claude-code-security-review GitHub Action?**

One input is required: `claude-api-key`, the Anthropic Claude API key used for the security analysis. It has no default, so you must supply it. Every other input of the action is optional. The Quick Start in the README passes the key from a secret:

```yaml
      - uses: anthropics/claude-code-security-review@main
        with:
          claude-api-key: ${{ secrets.CLAUDE_API_KEY }}
```

Check one condition on the key before using it. The README notes that it needs to be enabled for both the Claude API and Claude Code usage, so a key enabled for only one of the two doesn't meet the requirement.